# Troubleshooting Claude Code telemetry: missing errors and surprising plugin rows

These entries cover OpenTelemetry events that Claude Code sends to your configured exporter.

**No `claude_code.internal_error` events arrive from some machines.**
Check the provider and the environment. Claude Code does not emit this event when it runs against Amazon Bedrock, Google Cloud's Agent Platform or Microsoft Foundry. It also stays silent whenever `DISABLE_ERROR_REPORTING` is set. A zero count from such sessions says nothing about whether internal errors occurred.

**The event arrives, but it has no message or stack trace.**
That is the designed behavior. When Claude Code catches an unexpected internal error, it records only the class name in `error_name` (for example `"SyntaxError"` or `"TypeError"`) and an errno-style code in `error_code` (for example `"ENOENT"`). An empty `error_code` is also normal, because the Node.js errno code is reported only when present on the error.

**`claude_code.plugin_loaded` lists a plugin that never loaded.**
Look at `safe_mode`. It reads `"true"` for a session started with `--safe-mode` and `"false"` otherwise, and in safe mode the event also fires for plugins that don't load. The attribute requires Claude Code v2.1.169 or later.

**A plugin synced from claude.ai seems to have two `plugin_id_hash` values.**
The attribute is a deterministic hash of plugin name and marketplace, so compare the Claude Code versions behind the two values. For a synced plugin, Claude Code hashes the plugin name together with the marketplace name that claude.ai reports, or with `synced` otherwise. Versions before v2.1.246 didn't use the marketplace name that claude.ai reports in the hash.